# Troubleshooting Verification Portal enrollment links

An enrollment link lets an end customer of your Claude API platform link their user profile, the ID that marks their traffic, to their Anthropic organization at `portal.anthropic.com`. These are the failures you or the customer may run into.

### `POST /v1/user_profiles/{id}/action_urls` returns `404`

Start with the ID in the path, since an unknown user profile produces this status. If the ID is right, the other explanation is that creating enrollment links isn't enabled for your organization. The status code is identical in both cases.

### The `action_urls` call isn't usable from Microsoft Foundry

Microsoft Foundry does not offer this endpoint. If your Foundry deployment is hosted on Anthropic, make the call from the Claude API organization that created the user profile.

### The customer sees "Admin access needed"

Linking requires an admin or owner of the organization. The person can switch to an organization in which they have that role. Failing that, tell them an admin or owner of their Anthropic organization must open the link. Avoid circulating the URL widely to find the right person, because anyone who has it can use it until expiry.

### The customer sees "This invitation has expired"

The link ran out before an admin or owner opened it and logged in. The portal directs the customer to request another from you, so create a new link.

### The customer sees "This partner profile is already linked to a different organization"

One user profile can be linked to one organization, and the portal declines the new link. An admin or owner of the organization that currently holds the profile can unlink it under **Linked accounts** in the portal. Once that is done, create a new enrollment link and send it to the customer.